# Using CloudTrail to explain a refused CMEK attach

When a customer-managed encryption key (CMEK) won't attach to a workspace on Claude Platform on AWS, two pieces of evidence are available: the key policy and the audit log.

The policy comes first. Print it with `aws kms get-key-policy` and compare the output with the policy on the setup page. If attaching still fails after that, open CloudTrail in the AWS account that holds the key and find the denied `kms:` event. The event shows the calling principal. For cryptographic calls it also shows the encryption context; other calls don't carry that detail.

The calling principal suggests where to look next.

**If the denied caller is you,** review your own permissions. The principal you are signed in as needs three of them on the key: `kms:DescribeKey`, `kms:Encrypt`, and `kms:Decrypt`.

**If the denied call came from Anthropic's side,** reread the conditions in the policy's two service principal statements. Two conditions with similar names get opposite treatment:

- `aws:SourceAccount` must go. Anthropic's calls to the key send only the source ARN, so remove this condition from both statements.
- `aws:SourceArn` must stay. Deleting it to get past the error is the wrong fix. When the policy doesn't list workspaces, check that the condition's value matches the ARN of the workspace you are attaching the key to, and correct the value if it doesn't.